**Q: How do I get the How We Claude Code phase 3 app running locally, and where do I point my browser?**

Start in the `how-we-claude-code/` folder of Anthropic's anthropics/cwc-workshops repository and run three commands:

```sh
cd phase-3-verify
bun install
bun run dev
```

The first command enters the phase 3 project, the second installs its dependencies, and the third serves the app. Open http://localhost:5199 to see the app, a Vite + React todo app that demonstrates a verifiable component architecture. The dashboard is at the `/verify` path. Phase 3 is the only part of the How We Claude Code workshop that ships fully built, since phases 1 and 2 are prompts that you run yourself.